An elevator maintenance company's engineer has handlers for two approval failures when she links the company's bucket to the Claude workspace behind a fault-log summarizer. A third one lands in the unhandled branch.

The Admin API attach request for External Storage, the customer-owned storage of Enterprise Frontier Safeguards (EFS, in beta), can return `approval_required` in addition to `grant_required` and `authorization_check_unavailable`. The names look alike, but the subjects differ. The latter two are about Anthropic's approval of customer-owned storage: one says the workspace isn't covered, and the other says the approval couldn't be checked at that moment. `approval_required` is tied to getting Anthropic's approval to turn off Anthropic Human Review in EFS.

Her new branch should therefore label the failure as a matter of Human Review approval, so that whoever reads the log pursues that approval rather than the storage one.